Containment, disclosure and customer communications are calls that humans should make during a security incident involving AI agents. The surrounding work suits models, which should draft the postmortem, pursue parallel investigation tracks, capture artifacts and take notes. This division of labor comes from Anthropic's Zero Trust for AI agents guide, which puts it in one line: "automate the bookkeeping around incidents, not the decisions."